**Settling an upgrade debate with tests**

A real-estate platform uses Claude to write property descriptions. Whenever a new model appears, the team tries three or four listings by hand and argues about which output feels better.

A four-step process decides whether to upgrade or change Claude models:

1. Create benchmark tests specific to the use case. A good evaluation set is the most important step in the process.
2. Test with actual prompts and data.
3. Compare performance across models for accuracy of responses, response quality, and handling of edge cases.
4. Weigh performance and cost tradeoffs.

The team assembles an evaluation set from real listings, including odd ones such as houseboats and empty lots. It runs the production prompt on Claude Haiku 5.5 and Claude Sonnet 5.6, scores both on the three measures, and sets any difference in performance against the difference in cost.